A request that ran with thinking off on Claude Opus 5 fails once the model is swapped for Claude Sonnet 5.5. The Claude API answers with a 400 error that opens with `To turn thinking off on this model, send "thinking": {"type": "between_tools"} instead of {"type": "disabled"}.` Nothing is wrong with wanting thinking off on Claude Sonnet 5.5, but the model takes a different type for it. With effort no higher than `high`, the working value is:

```json
"thinking": {"type": "between_tools"}
```